A limit is a kind of change with its own standard for "kept" in a measured latency search on a Claude API workload. Most changes earn that status by shortening the wait on the chosen metric. For a limit, three other things are examined: whether quality held, how many tasks the limit ended, and what the new worst case is. As with any kept change, the record also notes whether it costs quality or money.